**I hard-coded every `action` and `status` value I've seen on attestation events. Is that list complete?**

*Veteran detection engineer; I prefer strict enums and drop the rest.*

Don't treat it as complete. New values can appear in the fields of Security posture activities in the Compliance API Activity Feed. Keep activities whose `control`, `action`, or `status` value your rule does not list. A new `action` value can record an acceptance, so dropping unknown values could hide a risk decision from your security information and event management (SIEM) system.

The same caution applies to spotting automatic changes. Identify them by `actor.type`, as Anthropic's sample rules do with `system_actor`, and not by the value of `actor.service`.